**The dictionary lookup that hangs inside the container**

After moving Claude's scripts into a home-built, restricted container, the developer of a language-learning app finds that every call to the online dictionary fails. The same function worked on a laptop.

The developer has built self-managed sandboxed execution, one way to implement programmatic tool calling (Claude writing code that calls your tools) on your own infrastructure. Such a sandbox applies security restrictions, for example no network egress, meaning no outbound connections. The failure is the restriction doing its job.

Tools that require external resources need a protocol for running tool calls outside the sandbox. Here the dictionary request has to be handed to a process outside the container, and the answer handed back. In this approach the developer manages both the infrastructure and that inter-process communication. In Anthropic-managed execution, Anthropic handles secure tool call communication instead.